**Shortening a long threaded conversation with a summary**

When a conversation held on the server through the Claude Messages API's `thread` field grows too long, its earlier turns can't be replaced in place. Produce the summary in application code, then start a new thread: a create request carrying the summary as a normal message alongside `system` and `tools`. Don't reach for the `compaction` parameter, or a `compaction` block under the `compact-2026-09-04` header, since either gives a 400 with `thread`. Compaction is unsupported in message threads (beta header `message-threads-2026-08-12`).